**Troubleshooting: surprises when contributing to anthropic-sdk-ruby**

The answers below come from the CLAUDE.md guide of Anthropic's Ruby SDK repository.

*My code type-checked but raised `NameError` at run time. Why?*
Look for `T.must`, `T.cast`, `T.let` or `T.unsafe` in `lib/`, `examples/` or `test/`. These are helpers from the Sorbet type checker, and the `anthropic` gem doesn't load `sorbet-runtime`. Keep `T.*` inside `rbi/`.

*I called `assert_requested`. Why doesn't it count as an assertion?*
`test_helper.rb` turns on `prove_it!`, under which every test must assert something. The suite loads plain `webmock`, so `assert_requested(…) { |req| … }` needs a real `assert_*` beside it. A capturing `request_options: {middleware: ->(req, nxt) { … }}` is the alternative way to inspect the exact wire request. Streaming tests serve literal SSE bytes and check `accumulated_message`.

*My test class touches `ENV` or WebMock. What does it need?*
`parallelize_me!` is on, so classes run in parallel unless they `extend Minitest::Serial`, which hand-written classes touching process state do. They also `include WebMock::API`, pair `enable!` in `before_all` with `disable!` in `after_all`, call `reset!` in `teardown` and restore changed `ENV` values. Don't copy the few `i_suck_and_my_tests_are_order_dependent!` classes, which are debt.

*Autocorrect turned my `Type === value` into `is_a?`. Can I keep the original?*
Yes, when it is deliberate: fence it with `rubocop:disable Style/CaseEquality`.

*Which style points still need attention by hand?*
Rubocop settles most formatting. The recurring manual points are double quotes unless the string contains them (write `'{"a": 1}'`, YARD examples included), parentheses on calls with arguments inside methods and blocks, `alias_method`, bracketed symbol arrays and `_1`/`_2` block params.